Which wait needs shortening decides how to reduce thinking on the Claude API. If the goal is earlier visible output and replies open with a long think, the fitting setting turns off only up-front thinking. If the goal is a shorter task overall, turning thinking off eliminates thinking tokens and usually achieves it. Quality can drop either way, by a large share with thinking fully off, and support depends on the model and effort level.